Hard-coded pod names filled the shutdown script that a kayak-rental company's developer drafted for restoring self-hosted Claude Managed Agents on Kubernetes. The script had no dependable way to find the server.

The `kubectl` commands for the database swap pick out components by the `anthropic.com/role` label instead. Its values are `server`, `dispatcher` and `sandbox`, used as in `-l anthropic.com/role=sandbox`. The server's Deployment name comes from a lookup in the `cma-server` namespace:

```bash
server=$(kubectl -n cma-server get deployment -l anthropic.com/role=server -o jsonpath='{.items[*].metadata.name}')
echo "$server"
```

Later commands refer to the Deployment as `deployment/$server`, so the developer checks the echoed value before going on. If the output is empty, the thing to check is whether `kubectl` points to the right cluster.